# Four things attached to a Jira Cloud issue, compared

Issue links, remote links, comments and attachments each add context to an issue, and each has its own endpoints in the Jira Cloud REST API. The details here come from the reference in the jira-api skill of Anthropic's claude-tag-plugins repository. ADF stands for Atlassian Document Format, Jira's JSON tree for descriptions and comment bodies.

| | What it holds | Created with | One item |
|---|---|---|---|
| Issue link | A typed relation between two issues | `POST /rest/api/3/issueLink` | `GET/DELETE /rest/api/3/issueLink/{id}` |
| Remote link | An external web link | `POST /rest/api/3/issue/{keyOrId}/remotelink` | `GET/PUT/DELETE /rest/api/3/issue/{keyOrId}/remotelink/{id}` |
| Comment | An ADF body | `POST /rest/api/3/issue/{keyOrId}/comment` | `GET/PUT/DELETE /rest/api/3/issue/{keyOrId}/comment/{id}` |
| Attachment | A file | `POST /rest/api/3/issue/{keyOrId}/attachments` | `GET/DELETE /rest/api/3/attachment/{id}` (metadata or delete) |

The bodies differ in shape. An issue link names a type and two issues: `{"type":{"name":"Blocks"},"inwardIssue":{"key"},"outwardIssue":{"key"},"comment":{"body":<ADF>}}`. The available types, listed by `GET /rest/api/3/issueLinkType`, are `Blocks`, `Cloners`, `Duplicate`, `Relates` and custom ones. A remote link wraps everything in an object: `{"object":{"url","title","summary","icon":{"url16x16"}}}`. A comment takes `{"body":<ADF>, "visibility":{"type":"role","value":"Developers"}}`.

Reading differs too. Remote links are listed with a `GET` on the `remotelink` path. Comments are listed in pages under `.comments`, sorted with `orderBy` (`created` or `-created`) and expanded with `expand=renderedBody`; `POST /rest/api/3/comment/list` bulk-fetches them given `{"ids":[...]}`. An attachment's bytes come from `GET /rest/api/3/attachment/content/{id}`, whose 303 redirect requires curl's `-L`. Thumbnails at `/rest/api/3/attachment/thumbnail/{id}` exist for images only, and `GET /rest/api/3/attachment/meta` reports the global max size and enabled setting.